`get_current_datetime`, the Python tool function for Claude in the Claude with Amazon Bedrock course, hands its `date_format` argument directly to `strftime` without checking it. A nonsense format therefore produces no error:

```python
from datetime import datetime, timedelta

def get_current_datetime(date_format="%Y-%m-%d %H:%M:%S"):
    return datetime.now().strftime(date_format)

get_current_datetime("lkajsflkajsfd")  # returns "lkajsflkajsfd"
```

The meaningless string comes back unchanged in place of a timestamp.